**Keeping resume IDs when a session fails (Claude Agent SDK)**

A session that ends in an error does not cost you the identifiers used to resume a subagent. Variables set inside the message loop, such as the session ID and agent ID, are filled before the exception arrives, so catching it is enough: try/catch in TypeScript, try/except in Python. This ordering holds because a single-shot `query()` yields its error result first and throws or raises afterward.

```typescript
let sessionId: string | undefined;
try {
  for await (const message of query({
    prompt: "Use the endpoint-finder agent to find all API endpoints in this codebase",
    options: { allowedTools: ["Read", "Grep", "Glob", "Agent"], agents }
  })) {
    if ("session_id" in message) sessionId = message.session_id;
  }
} catch (error) {
  console.error(`Session ended with an error: ${error}`);
}
```